# Lab exercise: ask a Claude Managed Agents reviewer about one branch

**Given.** A TypeScript project with `@anthropic-ai/sdk` installed, a `client`, an `environment`, and an existing `agent`. The agent was created by `client.beta.agents.create` with `model: "claude-opus-5-6"`, `system: "You are a senior code reviewer."` and its `tools`.

**Task.** Start a session on the `main` branch of a GitHub repository, mounted at `/workspace/repo`, and ask for a review of the auth module with the event stream already listening.

**Solution.**

```typescript
const session = await client.beta.sessions.create({
  agent: { type: "agent", id: agent.id, version: agent.version },
  environment_id: environment.id,
  async_tools: { type: "enabled" },
  title: "Code review session",
  resources: [
    {
      type: "github_repository",
      url: "https://github.com/owner/repo",
      mount_path: "/workspace/repo",
      authorization_token: process.env.GITHUB_TOKEN,
      checkout: { type: "branch", name: "main" },
    },
  ],
});

const stream = await client.beta.sessions.events.stream(session.id);

await client.beta.sessions.events.send(session.id, {
  events: [
    {
      type: "user.message",
      content: [{ type: "text", text: "Review the auth module" }],
    },
  ],
});
```

**Marking notes.**

1. Model, system prompt and tools are not repeated in the session call, since they were set on the agent. The session supplies the environment, `async_tools`, the title and the resources, and refers to the agent by ID and version.
2. The repository is an entry in `resources` with five fields: `type`, `url`, `mount_path`, `authorization_token` and `checkout`. The token comes from `process.env.GITHUB_TOKEN`.
3. The request is a `user.message` event whose `content` is an array of blocks, here one `text` block. It travels in the `events` array of `events.send`, with the session ID as the first argument.
4. The `stream` call precedes the `send` call. Swapping them loses marks, because events that happen before the stream opens are not delivered on it.